**`fallback-credit` and `server-side-fallback` betas on a retry**

The `fallback-credit` and `server-side-fallback` betas are exempt from the matching rule of Claude's fallback credit beta. A refused request can use `fallback-credit-2026-06-01` and its retry `fallback-credit-2026-07-01`, but the retry must carry one beta from these two families. Apart from the exempt ones, betas have to be the same on both requests, and a different fallback model is no reason to add or drop one. Amazon Bedrock and Claude Models on Google Cloud (Google managed) return a 400 error for `server-side-fallback-2026-07-01`.